# Code review: summarizing Claude Design artifact publications from the Compliance API

The Python function under review processes parsed items from the `data` array of `GET /v1/compliance/activities` and lists Claude Design content published as claude.ai artifacts.

```python
def summarize(a):
    if a.get("type") != "design_project_artifact_published":
        return None
    return {
        "project": a["design_project_id"],
        "kind": a["project_type"],
        "public": True,
        "owner": a["actor"],
    }
```

**The type check is right.** `design_project_artifact_published` is the activity for a project's content being published as an artifact, which makes a snapshot of one of its files viewable outside the project's sharing settings. `design_project_id` is always present and looks like "design_proj_01HX...".

**`a["project_type"]` can raise `KeyError`.** The field is optional and may be null. When set, it is "project", "template", or "design_system".

**`"public": True` is wrong.** Publishing does not by itself open the artifact to everyone with the link, since a newly published artifact is by default visible only to its publisher. The optional `is_public` field holds the state after the call: true if anyone with the link can view it, false if not.

**`"owner"` mislabels the actor.** If a migration run did the publishing, `design_systems_migration_id` (for example "dsmg_01HX...") identifies that run, and the actor is whichever member started it. That member need not be the owner. The field is left out when no migration run was involved.

```python
def summarize(a):
    if a.get("type") != "design_project_artifact_published":
        return None
    return {
        "project": a["design_project_id"],
        "kind": a.get("project_type"),
        "public": a.get("is_public"),
        "actor": a["actor"],
        "migration_run": a.get("design_systems_migration_id"),
    }
```

In the revision, a missing `is_public` stays `None` instead of being reported as true or false.